**How to set the collector URL for a Claude API telemetry destination**

A telemetry destination is an OpenTelemetry collector endpoint registered for your organization with `POST /v1/organizations/telemetry_destinations`. Along with `workspaces`, the `endpoint_url` parameter is required. These steps produce a value that the Claude API accepts.

1. Find the base URL of your collector's OTLP/HTTP endpoint, such as `https://gateway.example.com`.
2. Check that the scheme is `https` and that the host is a hostname. An IP address isn't allowed.
3. Leave the port off, or write 443, which is the only port permitted.
4. Remove any query string, fragment, or username and password, and keep the URL within 2,048 characters.
5. Keep a path prefix such as `/otlp` if your collector uses one, but drop the per-signal path `/v1/traces`. The API appends that path on delivery.

```json
{
  "endpoint_url": "https://gateway.example.com/otlp",
  "workspaces": { "type": "all" }
}
```

Some collectors take traces on a path other than `/v1/traces`. For those, also set `traces.endpoint_url` to the full URL of the traces endpoint. The API posts to that URL exactly as you wrote it and appends nothing.

```json
{
  "endpoint_url": "https://gateway.example.com",
  "workspaces": { "type": "all" },
  "traces": { "endpoint_url": "https://gateway.example.com/ingest/spans" }
}
```

The traces URL obeys the same rules as the base URL, including the limit of 2,048 characters, except that any path is allowed. Its scheme, host and port must match those of the destination's `endpoint_url`, so it cannot point traces at a different server.